For Anthropic to accept a tunnel proxy's certificate, the signing certificate authority has to be registered with Anthropic for that particular tunnel. The Subject Alternative Name also needs to match the wildcard `*.<tunnel-domain>`, and the server certificate must still be within its validity period. These are the three items to verify in MCP tunnels on Claude Platform, a research preview feature, when inner TLS (Anthropic to your proxy) breaks and the proxy logs `tls handshake failed`.